A security analyst prefers firewall rules that name single hosts. When a colleague reported that clickable panels inside Claude chats weren't appearing, he copied one denied hostname ending in `claudemcpcontent.com` from the logs and allowed only that. Soon another colleague reported the same problem with a different hostname.

Adding hosts one at a time doesn't fit here. The interactive widgets that Claude Desktop and claude.ai use to display some tool results, including the MCP Apps that some connectors provide, come from generated subdomains of `claudemcpcontent.com`. The allowlist entry has to keep its wildcard:

```text
*.claudemcpcontent.com
```

The analyst should replace his single-host rule with this entry. Leaving the domain blocked is also possible: the apps otherwise keep working, but those widgets won't load.